**Q: I like readable IDs for debugging. Anything wrong with my MCP tool returning `cart_user42_2026-03-11` as the cart handle?**

It will function, but SEP-2567 (created 2026-03-11) recommends against it. A state handle is the identifier your Model Context Protocol server returns from a creation tool so the model can pass it to later calls. When the handle encodes internal structure, as `cart_user42_2026-03-11` does, it invites clients to parse it and models to guess it. An opaque value such as `bsk_a1b2c3` invites neither. A result in the recommended style looks like this:

```jsonc
{ "content": [{ "type": "text", "text": "Created basket bsk_a1b2c3" }],
  "structuredContent": { "basket_id": "bsk_a1b2c3" } }
```

This advice is non-normative, so the format remains your choice.